Tenant letters at a property-management firm are drafted by a C# program that calls Claude. The developer wants two log categories, one for 4xx responses and one for server-side failures, plus a special alert for payment trouble. No exception class has "402" or "billing" in its name.

The Claude C# SDK offers broad classes in `Anthropic.Exceptions` at several levels. `Anthropic4xxException` matches any 4xx. `Anthropic5xxException` matches any 5xx, 500, 504 and 529 among them. `AnthropicApiException` matches every error response of either kind. Status 402 (`billing_error`) has no dedicated class, so the program catches `Anthropic4xxException` and compares `StatusCode` to find it.

```csharp
try { await DraftLetter(); } // the app's method that calls Claude
catch (Anthropic4xxException e) { /* compare e.StatusCode to detect 402 */ }
catch (Anthropic5xxException) { /* 500, 504, 529 and other 5xx */ }
catch (AnthropicApiException) { /* any remaining error response */ }
```